The whitespace rules in the `CLAUDE.md` file of the anthropic-sdk-python repository say that attribute docstrings decide the spacing of a class body. If any attribute has a docstring, a blank line goes between every attribute, documented or not. If none has one, the attributes stay packed with no blank lines. In the guide's example, `timeout` has no docstring but is still set apart:

```python
class RetryConfig(BaseModel):
    max_retries: int = DEFAULT_MAX_RETRIES
    """How many times a failed request is retried."""

    timeout: float | None = None

    retry_on: tuple[type[Exception], ...] = TRANSIENT_ERRORS
    """Errors worth retrying. Anything else is raised on the first failure."""
```